**Q: Two of our Claude Enterprise MCP tunnels date from the research preview. One shows a beta banner and the other runs an alpha chart. Can I write a single migration plan for both?**

No, they take different paths. The tunnel with the banner "This is a beta tunnel" can't be upgraded in place. You replace it with a new tunnel that has a new domain, so every connector gets a new URL.

The tunnel on a `3.0.0-alpha` release of the chart is upgraded instead. It keeps its ID, its domain and its connectors, although the upgrade can cut long calls. Contact your Anthropic account team for the alpha steps before you create a token or upgrade.